The plays in the AI-native SDLC playbook, a Claude Academy course on the software development lifecycle (SDLC), come with general prerequisites. A person running them should be comfortable working in Claude Code day to day and should have a Git repository and a CI pipeline that they are allowed to change. Each play also names its own prerequisites under "Getting started", and several plays have none.